**Q: Why would a funding query about an investor return nothing when I use the S&P Global funding-digest skill?**

One cause that the skill names is a wrong `role` parameter. The funding-digest skill in the anthropics/financial-services GitHub repository distinguishes two values: `company_investing_in_round_of_funding` for queries from the investor's perspective, and `company_raising_funds` for the company that is raising money. If an investor-perspective query comes back empty, Claude is told to verify that it used `company_investing_in_round_of_funding` and not `company_raising_funds`. The check applies in reverse too, so an empty query about a company raising funds should be checked for the investor value.